# From Raw Frame to Window in the Zoom Video SDK for Windows

In the Zoom plugin's Windows Video SDK skill (anthropics/knowledge-work-plugins), a raw video frame passes through three stages before it is visible: delivery, color conversion and drawing.

Delivery happens in a C++ class that implements `IZoomVideoSDKRawDataPipeDelegate`. Its `onRawDataFrameReceived(YUVRawDataI420* data)` override handles each frame, while `onRawDataStatusChanged(RawDataStatus status)` deals with video going on or off.

Conversion turns YUV420 into RGB using ITU-R BT.601 integer arithmetic. For the pixel at column `x` and row `y`, the skill locates the samples and computes the channels as follows:

```cpp
int yIndex = y * width + x;
int uvIndex = (y / 2) * (width / 2) + (x / 2);

int C = Y - 16;
int D = U - 128;
int E = V - 128;

int R = (298 * C + 409 * E + 128) >> 8;
int G = (298 * C - 100 * D - 208 * E + 128) >> 8;
int B = (298 * C + 516 * D + 128) >> 8;
```

Here `Y` is read at `yIndex`, and `U` and `V` at `uvIndex`. After the three results are clamped to [0, 255], they are written as three bytes per pixel, blue first, then green, then red, which is the BGR format for Windows.

Drawing uses GDI. A `BITMAPINFO` structure describes the buffer as 24-bit, and its negative height marks the image as top-down:

```cpp
HDC hdc = GetDC(hwnd);

BITMAPINFO bmi = {};
bmi.bmiHeader.biSize = sizeof(BITMAPINFOHEADER);
bmi.bmiHeader.biWidth = width;
bmi.bmiHeader.biHeight = -height;  // Negative for top-down
bmi.bmiHeader.biPlanes = 1;
bmi.bmiHeader.biBitCount = 24;     // 24-bit RGB
bmi.bmiHeader.biCompression = BI_RGB;

RECT rect;
GetClientRect(hwnd, &rect);

StretchDIBits(hdc,
    0, 0, rect.right, rect.bottom,  // Destination
    0, 0, width, height,              // Source
    rgbBuffer, &bmi,
    DIB_RGB_COLORS, SRCCOPY);

ReleaseDC(hwnd, hdc);
```

`StretchDIBits` scales the whole frame to the window's client rectangle, and the call is bracketed by `GetDC` and `ReleaseDC`.